"Working with the API" is the first topic module of the Claude Academy course "Claude with Amazon Bedrock", coming right after the overview of Claude models. Its lessons are Accessing the API, Making a request, Multi-Turn conversations, System prompts, Temperature, Streaming, Controlling model output and Structured data. A quiz on working with the API closes the module.